**Do scheduled Claude Tag jobs get less access than when I type a request in Slack myself?**

No. In Claude Tag, which is Claude working inside your team's Slack channels, a session starts the same way whether a person or a schedule triggers it. When you tag Claude with a task, it runs in that thread's session, and the sandbox (the computer where Claude does the work) is released once the work finishes.

A routine follows that same loop, triggered by a schedule, a channel watch, or a repository event. It uses the channel's connections, so a recurring digest or a watcher can reach whatever a typed request in that channel could reach.